An internal app-builder lets employees describe a tool in plain English, and Claude writes the code. Some of those tools call a language model themselves, so the generated code has to contain an identifier for one. The team has been fixing that value by hand after each generation.

The fix is to tell Claude the value up front. For LLM-powered apps that need to specify a model string, the prompt should give both the model's name and its model ID, which is the exact string passed as `model` in a Claude API request. For Claude Opus 5.6:

```text
When an LLM is needed, please default to Claude Opus 5.6 unless the user requests
otherwise. The exact model string for Claude Opus 5.6 is claude-opus-5-6.
```

This sets a default while leaving users free to ask for something else. To default to another model, swap in its name and ID.